Years of coding conventions already sit in instruction files at the top of Dmitri's data pipeline repository. He is about to paste them all into a new rules file so that the agent fixing pull requests respects them, and he has also just edited one convention on a feature branch.

PR Steward, the agent that works on GitHub pull requests, already reads more than `.claude/skills/steward/SKILL.md`. It also takes instructions from files such as these at the repository's root:

- `CLAUDE.md`
- `.claude/CLAUDE.md`
- `.claude/rules/`
- `AGENTS.md`

Conventions that Dmitri keeps in those files reach PR Steward without being copied. The branch matters, though: PR Steward reads these files from the default branch. The convention that he edited on his feature branch has to be merged to the default branch before PR Steward reads the new wording.